Token charges above the listed model rates on a Claude Managed Agents bill can be traced to the agent's configuration. A surcharge of 1.1x, the same multiplier the Messages API uses for US-only inference, means the agent's `model.inference_geo` is pinned to `"us"`. Premium rates for fast mode mean the agent's `model.speed` is `"fast"`. Checking those two fields shows whether either increase is in effect for the agent's sessions.